**List the neighbor, too**

A weather-data startup restricts where its pods can send traffic. Its forecast server shares the namespace `tunnel` with the components that connect it to Claude Enterprise and has never been listed anywhere. Now a second server, on a VM, must be allowed.

In the MCP tunnel Helm chart's egress policy, a default rule allows pods in the release's namespace. The first entry under `networkPolicy.egress.mcpServers` ends that rule. Adding the VM alone would leave the forecast server uncovered, so both go into `values.yaml`:

```yaml
networkPolicy:
  egress:
    enabled: true
    mcpServers:
      - {labels: {app: forecast-mcp}, namespace: tunnel, port: 8080}
      - {cidr: 10.0.12.7/32, port: 9000}
```

An entry takes one of two forms: `labels`, `namespace` and `port`, or `cidr` and `port`. Installs that don't use the chart's egress policy leave `networkPolicy` out.